**Annotated listing: the `auth` block of an environment variable credential**

The Python SDK call below adds a Notion key to an existing vault in Claude Managed Agents (beta, header `managed-agents-2026-04-01`). Here `client` is the SDK client and `vault` is the record returned by `client.beta.vaults.create`.

```python
env_credential = client.beta.vaults.credentials.create(
    vault_id=vault.id,
    display_name="Notion API key for sandbox",
    auth={
        "type": "environment_variable",
        "secret_name": "NOTION_API_KEY",
        "secret_value": "ntn_your-secret-here",
        "networking": {
            "type": "limited",
            "allowed_hosts": ["api.notion.com"],
        },
        "injection_location": {"header": True},
    },
)
if env_credential.auth.type == "environment_variable":
    location = env_credential.auth.injection_location
    print(f"header: {location.header}, body: {location.body}")
```

**`secret_name`, `secret_value`.** The first is the environment variable's name. The second is the real secret, which the sandbox sees only as an opaque placeholder.

**`networking`.** Its `allowed_hosts` list names the hosts for which the placeholder is replaced. The host must also be allowed at the environment level for the request to succeed.

**`injection_location`.** This optional object is a sibling of `networking`, not a child of it. The boolean `header` covers request headers and the boolean `body` covers the request body. It answers "where in the request", while `allowed_hosts` answers "to which host", and neither setting depends on the other.

**The printed line.** The output is `header: True, body: False`. On create, a field left out of a supplied `injection_location` defaults to `false`, which is why `body` is off. Deleting the whole `injection_location` line would have the opposite effect on `body`: with no object at all, both locations are enabled.